**The MCP authorization discovery flow, in order**

The example authorization discovery flow in the Model Context Protocol (MCP) specification 2026-07-28 has five stages:

1. The client sends an MCP request with no token and receives `401 Unauthorized`.
2. The client obtains protected resource metadata from the MCP server, which gives the authorization server URL.
3. The client obtains authorization server metadata from the authorization server.
4. The OAuth 2.1 authorization flow takes place, and a token request yields an access token.
5. The client sends MCP requests with the access token.